A chief financial officer receives a request to approve a contract term and remembers the company accepting similar wording last quarter without fuss. She wonders why it is a problem now.

The likely explanation is built into the escalation-flagger skill in Anthropic's commercial-legal plugin (anthropics/claude-for-legal). A term that is fine when the company is on one side of a deal can be a hard no on the other. So the skill has Claude read the playbook section that matches the deal, either `### Sales-side playbook` when the counterparty is a customer or `### Purchasing-side playbook` when it is a vendor, and judge from that whether the term is inside the documented fallback positions or triggers an automatic escalation. The skill also has Claude note the side in the drafted ask, so an approver like her can see which playbook was applied.